**Q: I'm sketching the audience view for a Zoom webinar in our app, and I was going to include camera and unmute buttons, since surely attendees can switch those on themselves. Good plan?**

That assumption is mistaken. According to the Meeting SDK webinars reference in the Zoom plugin for Claude, part of Anthropic's knowledge-work-plugins repository, webinar attendees have restricted capabilities. They cannot send video, and they cannot unmute themselves unless they are promoted.

What attendees can do is view video, listen to audio, ask questions in Q&A and raise a hand. They can also send chat to panelists or to everyone, provided chat is enabled. Those permitted actions are the ones an attendee view can offer.